What is easy varies by person, so the word "easy" does not describe every reader's experience. For that reason, "simple" or "straightforward" is the recommended substitute in marketing copy. This word choice is one of the inclusive language rules in brand-review, a skill for checking content against brand guidelines that ships with the marketing plugin in Anthropic's knowledge-work-plugins repository.